**The sandbox's own identity as the lookup key**

A sandbox's own identity, with pod identity as one example, is what your back end uses to work out which Linked billing customer that agent sandbox serves. Values sent by the sandbox play no part in the decision. After identifying the customer, the back end sends that customer's OAuth access token and no other customer's token. Linked billing is part of Claude Platform OAuth, a Beta Service, and each customer's access token can bill only that customer.